Marek, a graduate student debugging a simulation, wants Claude Code at a higher effort level for one hard evening of work, limited to the session he has open.

The effort slider has a key for that. He runs `/effort` with no arguments to open the slider, moves it to the level he wants, and presses `s`. That key is the default for `effortSlider:thisSessionOnly`, which applies the focused effort level to this session only. The action belongs to the `EffortSlider` keybinding context and requires Claude Code v2.1.257 or later.

If Marek would rather press another key, he can run `/keybindings` and bind it in `~/.claude/keybindings.json`:

```json
{
  "bindings": [
    {
      "context": "EffortSlider",
      "bindings": {
        "o": "effortSlider:thisSessionOnly"
      }
    }
  ]
}
```

Enter and Escape are fixed on this slider and can't be rebound.